**Approval before an MCP App view opens**

Approval is a step that Claude can insert when a user opens an MCP App from an entry point, such as the app's listing on the Artifacts page. Claude may ask the user to approve before the view, the rendered instance of the app's UI, opens. Developers shouldn't count on the view being the first thing the user sees. Whether Claude asks can depend on the tool's permission, for example **Needs approval**, and on the conversation's permission setting.